`inference.credentials.supplier` tells a self-hosted Claude Managed Agents server how to obtain the credential that it sends to a model gateway, a service you run that receives the server's model calls. The `env` supplier reads one long-lived key from an environment variable. Two other values cover gateways that don't work that way. `oauth_exchange` is for a gateway that takes short-lived tokens, and `azure` is for a gateway that checks Microsoft Entra ID tokens against its own app registration. Whichever you pick, its block takes the place of the long-lived key's `credentials` block.

```yaml
inference:
  credentials:
    supplier: azure
    azure: { scope: "api://11111111-2222-3333-4444-555555555555/.default" }
```